**Asked by someone in a hurry:** My agent's built-in tools keep wanting confirmation. Quick fix is a handler that says yes to everything?

**Answer:** You do need a handler, but not that one. In Claude Managed Agents (beta), when built-in or MCP tools ask for confirmation, your client needs a branch that answers each `agent.tool_use` or `agent.mcp_tool_use` event whose `evaluated_permission` is `ask`. These are separate event types from `agent.custom_tool_use`, so a loop that handles only custom tools leaves them unanswered.

The branch should make a real decision per call. One that allows every call makes the `always_ask` permission policy behave like `always_allow`, which removes the check that the policy was set to provide. To cancel a call that asks for confirmation, deny it.